Chen ports an agent from Python to TypeScript and points both versions at a brand-new, empty store. Asked to carry on the last conversation, the Python build remembers yesterday's local chat and the TypeScript build starts blank.

Both behave as the Claude Agent SDK intends. When a `SessionStore`, the adapter that mirrors transcripts to external storage, has nothing for the session, the SDK runs under the real config directory, and the option passed decides the result. In TypeScript, `continue: true` begins a fresh session. In Python, `continue_conversation=True` carries on from the newest local session. The `resume` option acts the same in both languages: the SDK hands the ID to the Claude Code subprocess, which resumes the local transcript just as it would with no store attached. To get matching behavior from both builds against an empty store, Chen passes the local session's ID with `resume`.